`user_profile_ids` is an optional List of String argument of the `anthropic_workspaces` data source in the Anthropic Terraform provider. It keeps only the Workspaces that have one of the listed user profiles attached, where a user profile ID has the form `uprof_...`. The list accepts at most 10 IDs, and an empty list matches nothing. With this filter `before_id` isn't accepted, and paging goes forward with `after_id`.

```hcl
data "anthropic_workspaces" "example" {
  user_profile_ids = ["uprof_..."]
}
```